**I lean heavily on prompt caching with the Claude API. Do all those cached tokens push me toward the ramp limit?**

Cache reads don't, but cache writes do. A ramp limit caps how fast your organization's token usage on a model can grow, and it counts input the same way the cache-aware input tokens per minute (ITPM) limit does:

- Tokens read from the cache (`cache_read_input_tokens`) are not counted.
- Tokens written to the cache (`cache_creation_input_tokens`) are counted.
- Uncached input tokens (`input_tokens`, those after the last cache breakpoint) are counted.

A request that reads a large document from the cache therefore adds little input toward the ramp limit, while the request that first writes that document to the cache counts those tokens.